The `model` argument, not a header, decides whether mid-conversation system messages are available. These are `{"role": "system", ...}` entries that give operator instructions inside `messages` during a Claude API conversation. The Anthropic Python SDK sends them through the ordinary `client.messages.create`, without any beta header. In this example, `MODEL_ID` has to name a model that supports the feature:

```python
response = client.messages.create(
    model=MODEL_ID,
    max_tokens=16000,
    messages=[
        {"role": "user", "content": user_message},
        {"role": "system", "content": "Terse mode enabled - keep responses under 40 words."},
    ],
)
```